Monday morning, six engineers at a language-dictionary company report the same symptom: they can't sign in to Claude Code with their Claude Console accounts. On Friday an admin had archived several workspaces that seemed unused, including one named **Claude Code**.

That workspace is what Console-billed sign-in relies on. Anthropic creates it automatically the first time a member of the organization signs in to Claude Code with a Console account, adds each later member the same way, and Claude Code mints a per-user API key in it at sign-in.

Archiving the Claude Code workspace disables Claude Code sign-in through Console billing for the whole organization. Archiving can't be undone. Any list of workspaces to archive, whether handled in the Console or through the Admin API, should leave the Claude Code workspace out while members use it.